**Q: What should I check in the docs before shipping a slash command?**

The command-development skill in Anthropic's plugin-dev plugin has a twelve-item checklist to complete before releasing a Claude Code command. Two items concern the frontmatter, the YAML block at the top of the command file, where `description` and `argument-hint` are set.

```markdown
- [ ] Description in frontmatter is clear
- [ ] argument-hint documents all arguments
- [ ] Usage examples in comments
- [ ] Common use cases shown
- [ ] Error messages are helpful
- [ ] Requirements documented
- [ ] Related commands listed
- [ ] Changelog maintained
- [ ] Version number updated
- [ ] README created/updated
- [ ] Examples actually work
- [ ] Troubleshooting section complete
```